**`/artifact-capabilities` in Claude Code**

`/artifact-capabilities` is a bundled skill in Claude Code, meaning a prompt handed to Claude that works like a skill you write yourself. It loads the reference for the runtime capabilities that a published artifact can use, for example calling your connectors or offering a file download. The reference includes which of those capabilities your account has. Only some sessions that have artifacts offer this skill.